**The Engineering plugin for Claude**

The Engineering plugin streamlines engineering workflows for people who use Claude. Its scope covers standups, code review, architecture decisions, incident response and technical documentation. It works with a team's existing tools, and it also works standalone. In Claude Cowork it serves as a starting point for design docs, because it ships with skills such as `/system-design` and `/architecture`.